`requests.get` performs each Parquet file download in the Claude Cookbook tutorial "How to build a RAG system using Claude and MongoDB" (March 6, 2024). The Python call sends the Hugging Face token `hf_token` as a bearer header and sets `timeout=60`. On status 200 the content is wrapped in `BytesIO` and parsed by pandas; any other status prints the URL and status code.

```python
headers = {"Authorization": f"Bearer {hf_token}"}
response = requests.get(parquet_file_url, headers=headers, timeout=60)
if response.status_code == 200:
    parquet_bytes = BytesIO(response.content)
    df = pd.read_parquet(parquet_bytes)
else:
    print(
        f"Failed to download Parquet file from {parquet_file_url}: {response.status_code}"
    )
```